Ingrid administers Microsoft 365 for an engineering consultancy. Her draft rollout of Claude for Excel and Word puts one shared secret for the company's Microsoft Foundry resource into the deployment file, and she is tired of tracking where copies of it end up.

Keyless sign-in for Foundry direct fits her case. Foundry direct is the path on which the Claude add-in for Microsoft 365 calls a Foundry resource directly. With keyless sign-in, each user authenticates to that resource with their own Microsoft Entra ID token instead of a shared resource key. The manifest, the file that deploys the add-in, embeds no key, and no key is stored on the device of a user who connects this way. Ingrid enables it through manifest URL parameters that include `gateway_auth_source` set to `entra`, and she leaves out `azure_api_key`.